An administrator of a Claude Enterprise organization who has a Connector's ID and wants that single record sends a GET request to `/v1/organizations/connectors/{connector_id}` on the Claude API. This is the Get Connector endpoint, and the record it returns describes one remote MCP server that the organization added. It is one part of the beta Connectors API, so the `anthropic-beta: ce-connectors-2026-09-16` header is mandatory. Availability is limited to Claude Enterprise, and it excludes organizations that have HIPAA readiness enabled as well as Claude Platform (Claude Console) organizations.